**`plugin.name` and `plugin_id_hash` on `claude_code.hook_registered`**

Claude Code adds two attributes to the `claude_code.hook_registered` OpenTelemetry event when `hook_source` is `"pluginHook"`. `plugin.name` names the plugin that contributed the hook. For plugins outside the official marketplace and the built-in bundle, it reads `"third-party"` unless this is set:

```bash
export OTEL_LOG_TOOL_DETAILS=1
```

`plugin_id_hash` is a deterministic hash of the plugin name and marketplace. Claude Code sends it only to the exporter you configured, and it lets you count distinct contributing plugins without recording their names.